**Q: Planning a design-review bot that sees lots of mockups. My instinct is a max-images limit. Is that the recommended first move?**

A limit is the fallback, not the first choice. On Claude API models with preserved thinking, such as Claude Haiku 5.5, removing an image from an earlier turn is an edit that costs the reasoning after it. The order of preference is:

1. Downscale images at ingestion, before the first request that carries them. Keeping every image then becomes affordable, and this is the only option that loses nothing.
2. Return generated or fetched images inside the `tool_result` of the tool that produced them, where server-side context editing can clear them later.
3. Apply a client-side cap over user-turn images only when it is unavoidable, accepting that each crossing is an edit.